Chat and Cowork were both set to turn on at 12:00 PM PT on December 17, 2026 in third-party (3P) Claude Desktop deployments that had kept the two off with three older keys. Removing those keys had the same effect, and the exception was a deployment with `desktopHome` set to `off`. That moment was when the app would cease reading them, following their deprecation in v18.57950.1 on 2026-12-08. The keys were `chatTabEnabled`, `coworkTabEnabled` and `chatAdvancedFileAnalysisEnabled`.